A travel agency routes its PHP itinerary builder through an internal gateway. The gateway wants its own token, and the Claude API behind it wants an API key. The old code passed both to the client constructor and let the SDK send two headers.

In the PHP SDK release for API version `2026-10-21`, that constructor call throws `\InvalidArgumentException`, because `Anthropic\Client` takes at most one credential. The gateway setup still works in three steps:

1. Pass the gateway token as the client's credential, with `new Client(authToken: $token)`.
2. Add the API key as an `X-Api-Key` header in a middleware, the code that modifies each outgoing request.
3. Configure the gateway to remove its `Authorization` header before it forwards the request.

The third step matters because the Claude API expects one credential for each request. The gateway sees both values, and only the key travels on to the API.